**Fable 5.1 and Fable 5.2 are one point release apart, so surely bouncing between them keeps the thinking both ways?**

Only one way. Claude Fable 5.2 reads Claude Fable 5.1's thinking blocks, but no model released earlier than Claude Fable 5.2 and Claude Mythos 5.2 reads theirs. Stepping back from either one to Claude Fable 5.1, to Claude Opus 5.5, or to a refusal-fallback model is a downgrade. The Claude API drops the unreadable blocks from that request with reason `model_binding_mismatch`, and the earlier model answers without that reasoning. Nothing fails: the status is 200 whether `prefix_mismatch_behavior` is `"error"` or `"drop_block"`. Claude Opus 5.6 is a different case, as it does read blocks from both 5.2 models.